**Resuming an MCP push subscription after a disconnect**

To pick up where it left off after a dropped connection, a Model Context Protocol client needs to know how far each push subscription had progressed. Under the MCP Events extension (SEP-3415, Final, created 2026-10-05), the server attaches that position to each event it pushes over the long-lived `events/stream` request, and the client records the latest value separately per subscription. Some event types cannot be replayed, and for those the server is allowed to send `null`. The field that holds this position is named `cursor`.